A school administrator in Ohio prints a generated permission form and finds it laid out for a different paper size than the one in the office printer. Anthropic's docx skill names the cause: docx-js, the `docx` npm library used to create Word files, defaults to A4. US Letter has to be set explicitly in DXA units, where 1440 equals one inch:

```js
page: { size: { width: 12240, height: 15840 } }
```

Those numbers give 8.5 by 11 inches. If she later wants a sideways bus schedule, the width and height should not be swapped by hand. The skill says to pass the portrait dimensions together with `orientation: PageOrientation.LANDSCAPE`, because docx-js swaps width and height internally.